**The `amr` claim in sign-in with Claude**

`amr` is the ID token claim that shows how the person signed in to Claude. In signing in with Claude, a beta service on Claude Platform, it is an array with one value:

```json
{ "amr": ["otp"] }
```

`otp` means an emailed sign-in link, a sign-in code, or an organization invite link. `fed` means Google, Apple, Microsoft, or single sign-on. In any other case the claim is absent, and an ID token from a refresh doesn't carry it.